# Troubleshooting: The RBAC Group Member List Looks Incomplete

**Applies to:** the List RBAC Group Members endpoint of the Claude API, which lists who is in an RBAC Group through `GET /v1/organizations/rbac_groups/{rbac_group_id}/members`.

**Symptom: only 20 members come back.** This matches the default page size. When the `limit` query parameter is omitted, each page holds up to `20` items. Raising `limit` returns more per page, up to the maximum of `1000`; the minimum is `1`.

**Symptom: members are still missing after raising `limit`.** Check `has_more` in the response. A value of `true` means that more results exist in the page direction that was requested, so the current page is only part of the list. A group larger than 1000 members cannot fit on one page at any permitted `limit`.

**Symptom: the second request returns the same members as the first.** The likely cause is a request that omits the pagination token. The response field is named `next_page`, but the query parameter that receives it is named `page`. Copy the `next_page` value into `page` on the following call to get the next batch. Since `next_page` may be null instead of a string, code should handle both cases.

**Symptom: the organization cannot use the endpoint at all.** Confirm the organization type before debugging the request. The RBAC Groups API, including this member listing, is offered only to Claude Enterprise organizations.